The skill-reviewer agent examines a Claude Code plugin skill in three areas: description quality, content organization, and progressive disclosure, meaning a lean SKILL.md with detailed content kept in references/. The skill-development skill in Anthropic's plugin-dev plugin recommends using this agent during validation, with the following request:

```
Ask: "Review my skill and check if it follows best practices"
```